**I copied the ID out of my Claude project's URL to tag it through the Admin API. A coworker says that's the wrong ID. Which one do I need?**

Your coworker is right for classic projects. The beta Admin API for Claude Enterprise project tags uses the `claude_proj_` ID, not the ID in the URL. The new version of projects (beta) is the exception: there you use the `chan_` ID from the URL. To list IDs, call:

```
GET /v1/organizations/analytics/apps/chat/projects?date=YYYY-MM-DD
```

Pick a date at least one day old. Only projects with chat activity on that date are returned, so a project without chat activity that day won't be listed. The call requires the `read:analytics` scope, so turn on the Analytics API and add that scope to your key.